**Q: Medium effort outscored high on our Claude eval. That has to be a bug in our harness, doesn't it?**

Not necessarily. Effort curves differ by Claude model family, and they don't always rise with effort. Among measured cases, one family scored better at medium than at high. Another measured score curve had a knee, a bend between the extremes that you can't see if you test only the lowest and highest effort levels.

So your result is plausible, though one run can't prove it: a single eval pass can swing several points on sampling alone. Repeat the runs before ranking the two settings, and check that realized thinking tokens changed between medium and high. Don't carry a curve from one family over to another.